**Connection matching in Claude for M365 third-party platform deployments**

The connection is an extra chat history key when Claude for M365 is deployed on a third-party platform without a Claude account sign-in. It means the gateway URL, Foundry resource, Google Cloud project, or AWS account in use. After the connection changes, earlier conversations are hidden until the earlier connection is used again. Hidden conversations still count toward the 50 that each Office app keeps, so saving new ones deletes the oldest. Signing out in order to change the connection deletes Outlook conversations.